**Q: Some of my wallets were added to Tres earlier. My understanding is that uploading them again just updates them and doesn't create copies. Is that correct?**

That's correct, according to the `tres-wallets-upload` skill in the TRES Finance plugin for Claude Code. The skill says the TRES API will update an existing wallet, not duplicate it. For that reason a match is treated as a warning rather than an error: Claude marks the row in yellow with the text "Exists (ID: XXXXX)", with the wallet's ID in place of XXXXX, for example `⚠️ Exists (ID: 12345)`.

Such rows get their own count in the summary, `X new | Y already exist | Z errors`. The lookup that finds them runs only for batches of up to 200 wallets.